**Q: I build competitive landscapes for a living, and vague lines like "well tolerated" drive me mad. What does asset-comps actually demand for marketed and late-stage competitors?**

It demands numbers. The asset-comps skill in Anthropic's anthropics/life-sciences repository classes marketed and late-stage competitors as threat Levels 1–2, and its Research phase gathers the following for them:

- Efficacy for each pivotal trial with specific numbers (response rates, confidence intervals, p-values), plus the population, line of therapy and comparator.
- Safety with incidence rates, not just "common AEs" (adverse events).
- Dosing and route: dose, frequency and route of administration.
- Limitations and unmet needs.
- Commercial context from public filings, if the product is marketed.
- Head-to-head data, if available.